A game studio wired a Claude agent to its internal bug tracker. After a developer tidied up `config.yaml`, the proxy started logging `no route for host`.

This proxy is part of MCP tunnels on Claude Platform, a research preview feature, and it forwards tunnel traffic to upstream MCP servers such as the bug tracker. The message has two known causes. Either the `tunnel_domain` value differs from the domain assigned to the tunnel, or `config.yaml` was edited and the proxy was never restarted.

One procedure covers both. Open the tunnel detail page, copy the domain exactly as shown there, and set `tunnel_domain` to it. Then restart the proxy:

```bash
docker compose restart mcp-proxy
```

The studio's developer should run the restart even if the domain already looks right, since an edit without a restart produces the same log line.